**`/focus` in Claude Code**

`/focus` is a Claude Code command that switches to a quieter view of the conversation. It shows only three things: your last prompt, a one-line summary of tool calls with edit diffstats, and the final response. It is one of the ways to review a conversation in fullscreen rendering, the CLI's research-preview display mode. The setting persists across sessions, so it stays on until you run `/focus` a second time to turn it off.